A review-triggering redirect URI change, for a live Sign in with Claude OAuth app (beta), comes in one kind only. It is the addition of a URI that isn't local (`localhost`, `127.0.0.1`, or `[::1]`) and that isn't under the proven domain of the homepage or of a registered redirect URI. A proven domain is one that you've shown you control with a DNS TXT record. For this change, the new URI and the homepage both have to be on proven domains. If Anthropic invoices your organization, changes need no review.